**When I ask Claude to break down a metric drop, I want one culprit and not a giant table of cuts. How should I word it?**

Name the segments you want tried. In Claude Cowork, a line such as "Segment by plan, platform, and signup source until you've isolated the driver" gives Claude a search order for the isolation. A segment here is a way of splitting users, and the driver is the group responsible for the change. With the order spelled out, the resulting narrative points to the one segment that explains most of the move, rather than laying out a grid of every possible cut for you to interpret.